eval-audit-and-sweep, Anthropic's example skill for the "Picking the Right Model" workshop, has a Phase 1 audit of an eval and a Phase 2 sweep across models and parameters. When a user asks for both, or when the request is ambiguous, the skill tells Claude to run Phase 1 first. Its stated reason is that "a sweep over a broken eval produces misleading numbers."